`NativeEventHandler` is the sample native class in the C++/CLI native-to-managed callback pattern of the Zoom plugin's Windows Video SDK guide. It implements the SDK's callback interface, works from a forward declaration of the managed `ref class` wrapper, and keeps the wrapper in a `gcroot` member (a GC-safe reference) that its constructor sets. The SDK calls each callback on a background thread. The callback copies the member into a local `ManagedWrapper^` handle, checks it for null, and then calls a wrapper method.

```cpp
namespace MyLibraryWrapper { ref class ManagedWrapper; }

class NativeEventHandler : public INativeEventListener {
private:
    gcroot<MyLibraryWrapper::ManagedWrapper^> m_managed;

public:
    NativeEventHandler(MyLibraryWrapper::ManagedWrapper^ wrapper) 
        : m_managed(wrapper) {}

    void onEvent(int eventCode, const wchar_t* message) override {
        MyLibraryWrapper::ManagedWrapper^ wrapper = m_managed;
        if (wrapper) {
            wrapper->FireManagedEvent(eventCode, gcnew String(message));
        }
    }
};
```